The Models API, the Message Batches API, and several Admin API endpoints page their lists differently from the Claude API endpoints that use `page` and `next_page`. Their requests take the query parameters `after_id` and `before_id` in place of `page`. Their responses return `has_more`, `first_id`, and `last_id` in place of `next_page`. The reference page for each endpoint lists its exact pagination fields.